**build-mcp-server: five-phase workflow**

`build-mcp-server` is the core skill, and the entry skill, of the MCP Server Dev plugin for Claude. It helps build MCP (Model Context Protocol) servers through a structured workflow of five phases:

1. It interrogates the use case.
2. It recommends a deployment model.
3. It selects a tool-design pattern.
4. It picks a framework.
5. It scaffolds the project.